An online furniture retailer receives thousands of support emails a day, and each one needs a label (delivery, refund, damaged item) so it reaches the right team within seconds. The developer has been maintaining a pile of keyword rules that break whenever a customer phrases a complaint differently.

Claude Haiku 5.5, available through the Claude API, is built for this kind of job: high-volume work where latency matters. The workloads it is designed for include classification, routing, extraction, and subagent tasks, in which a model handles one piece of work handed to it within a larger agent system. Labeling each email is classification, sending it to a team is routing, and pulling out the order number is extraction. The developer can replace the keyword rules with requests to Claude Haiku 5.5 for all three steps.